**Hi! Our admin has been changing the web search settings in the Claude Console, and I'm wondering if that touches my Claude Managed Agents sessions or if my agent's config wins?**

It touches them. The organization's web search settings, found on the Capabilities page of the Claude Console, govern `web_search` in Claude Managed Agents sessions too (beta header `managed-agents-2026-04-01`).

Suppose the administrator disables web search. Each `web_search` call then hands the agent an error result, but the session itself keeps going.

Suppose instead the organization restricts search domains. Your agent's config does not override that. A search result reaches the agent only when it is permitted by the organization's domain restrictions and also by the agent's per-tool lists, meaning the `allowed_domains` or `blocked_domains` on its toolset entry. Allowlisting `arxiv.org` on the agent won't help if the organization excludes it.